Why would Anthropic trust a certificate generated on a campsite-booking company's own host? The developer linking its private availability server to claude.ai suspects a manual upload step is hiding somewhere.

In an MCP tunnel in Claude Enterprise, which serves a private Model Context Protocol (MCP) server as a custom connector, the `setup` container handles this. Called the setup component, it creates two things: the server certificate for the proxy (`mcp-proxy`) and the certificate authority (CA) that signs that certificate. It then adds the CA to the tunnel. With the CA in place, Anthropic can verify the proxy's certificate.

Adding the CA is the purpose of the setup token, one of two tokens an Owner creates with the tunnel in claude.ai. The other, the connect token, belongs to `tunnel-client`. The setup component uses the tunnel certificate API, which is in beta, unless the company uses its own certificates.